Respond automatically is a channel setting in Claude Tag, the Anthropic product that adds @Claude to a channel. It decides whether Claude answers messages that do not tag it. Anyone in the channel can turn it off by asking. With the setting off, Claude is mention-only in that channel, so requesters need to include @Claude in their posts to get an answer.